**Worked Reading: Sorting the Claims and Figures in Anthropic's Founder's Playbook**

Statements about speed in Anthropic's "The Founder's Playbook: Building an AI-Native Startup" come in two kinds, and this exercise separates them.

**Step 1: Identify the general claims.** The guide asserts that validation cycles, which used to take months, now take afternoons. It also says a founder can reach a working prototype without a co-founder who knows the right stack, provided there is a clear problem and a few focused sessions with a coding agent. Both are Anthropic's broad statements about startups, and neither is tied to a named company.

**Step 2: Identify the company figures.** Carta Healthcare runs its clinical abstraction platform on Claude, and the guide attaches two numbers to it:
- 22,000 surgical cases processed per year, which measures volume.
- A 66% reduction in data abstraction time, which measures speed.

Anything, a product powered by Claude and the Agent SDK, carries a number that measures reach: 1.5 million users helped to turn ideas into working software products without writing code.

**Step 3: Relate the figures to the claims.** Anything's story bears on the prototype claim. Its AI agent handles the full build so that solopreneurs can focus on their domain expertise, and the guide cites a non-technical founder who built a full recruiting platform with it and was already selling that platform. Carta Healthcare's 66% describes one task on one company's platform, so it should be quoted with that company's name and not as a rate for startups in general.